`Messages.Create<T>()` is the generic overload in the Claude C# SDK for structured outputs, which make Claude's response follow a schema. The type argument `T` is a plain C# class or record. From it the SDK derives a JSON schema and transforms that schema, and it later parses each text block of the response back into `T`.

```csharp
var client = new AnthropicClient();

var response = await client.Messages.Create<ContactInfo>(new MessageCreateParams
{
    Model = Model.ClaudeOpus5_6,
    MaxTokens = 1024,
    Messages = [
        new UserMessageParam { Content = "Extract: John Smith (john@example.com)" }
    ],
});

public record ContactInfo
{
    public string Name { get; set; } = "";
    public string Email { get; set; } = "";
}
```